Craft appears among the plugins on the Claude Marketplace, at claude.com/marketplace/plugins/craft, where its tagline reads "Notes & second brain". Its listing describes three things a user can do with it directly from Claude: create structured documents, manage tasks and build a personal knowledge base. The page offers an "Add to Claude" link for the plugin.